**Worked example: exposing a `docs` MCP server through a Claude Enterprise MCP tunnel**

An engineer runs a tunnel stack with Docker Compose. Its proxy config has a route, a named mapping to an internal server, called `docs`, and the server answers at the path `/mcp`. The tunnel's page in claude.ai shows the domain `abc123.tunnel.anthropic.com`. The OAuth authorization server is outside the network and doesn't block Anthropic.

**Confirming the client connected.** From the deployment directory, the engineer runs:

```bash
docker compose logs tunnel-client | grep -E "relay authenticated|at capacity"
```

The output contains `relay authenticated` lines naming `docs` and nothing reading `at capacity`. Anthropic has accepted the connect token.

**Building the URL.** Route name, tunnel domain and server path combine into `https://docs.abc123.tunnel.anthropic.com/mcp`. A second MCP server would need a custom connector of its own, since the rule is one per server. Had this been a further install of a tunnel where `docs` already had a connector, the engineer would skip it.

**Handing off.** The engineer sends an Owner the URL, the authentication settings and the OAuth client ID. In **Organization settings > Connectors**, the Owner clicks **Add** (it may read **Add connector**), picks the custom connector option, and answers **Web** if asked for a type. The Owner fills in the URL, checks the name, chooses the authentication settings, keeps **Tunnel OAuth configuration** off, and clicks **Add**.

**What remains unproven.** The log lines said nothing conclusive about the domain or the certificate. Those are shown correct only when a tool call goes through the tunnel, so a member connects to the connector, signs in, and asks Claude to use one of its tools.